The external ID is the single value that you set in a trust policy copied from the CloudFormation template for Enterprise Frontier Safeguards (beta) customer-owned storage on Amazon S3. Use the value shown by the **Your own tooling** option in the Claude Console's **Connect storage** dialog, and leave the rest untouched. In the copied permissions, swap the template's references for your own values, such as your region and KMS key ARN. Then compare every IAM role with the template yourself, since the dialog's **Test setup** check reads neither permissions nor trust policies.